Eli is deciding how to spend his last week before releasing a server built for one job: analyzing survey data. The tools work, but early testers say they aren't sure how to ask Claude to use them well. He could write a long how-to guide or find something more direct.

This is where prompts on a Model Context Protocol (MCP) server are particularly valuable. MCP prompts are pre-written instruction templates, and they pay off most when a server has a specific focus area, such as document management, data analysis, or code generation. Eli's server fits that description, so he can give users well-tested prompts that use his tools effectively. In Python, he defines each one with `@mcp.prompt(name=..., description=...)`, names the relevant tools in the prompt text, and checks the generated messages in the MCP Inspector's Prompts tab.